**Q: My first manual run of `scheduled_review.py` exited 1 with `error_max_budget_usd`. Can I schedule it anyway and let tomorrow's run pick up the rest?**

No, tomorrow's run would fail the same way. In the Claude Cookbook's scheduled repository reviewer (Python Claude Agent SDK), the first run is a cold review, the full pass that establishes the baseline later runs resume from. A cold run that can't fit its budget never establishes that baseline, so every scheduled cycle repeats the same failure.

Raise `FIRST_RUN_BUDGET_USD` in the script before you schedule anything, then run it by hand again:

```bash
cd /srv/reviewer && . ./reviewer.env && .venv/bin/python scheduled_review.py /path/to/your/repo
```

Add the cron entry once you see `REVIEW-RUN-COMPLETE: cold`. Follow-up runs have a separate cap, `FOLLOW_UP_BUDGET_USD`.